**Our router makes Claude call a `classify_ticket` tool on every request. A colleague wants to add `budget_tokens` thinking on Claude Sonnet 4.6. Will the two work together?**

No. A request with `budget_tokens` uses manual extended thinking (`thinking: {"type": "enabled"}`), and the Claude API doesn't support forced tool use in that mode. Only these `tool_choice` values are supported:

```json
{"type": "auto"}
```

```json
{"type": "none"}
```

The first is the default, so it applies when you omit `tool_choice`. Neither value forces a call to `classify_ticket`.

Claude Sonnet 4.6 also offers adaptive thinking. That mode accepts forced tool use, except on the models that Anthropic lists under "Forcing tool use." Where it's accepted, the forced call skips thinking, so the response has no `thinking` block.